An HR manager learns that his company has added an AI teammate to Slack. His team discusses promotions in a private channel, and he wonders whether the new assistant can read those conversations.

Claude Tag (beta), the product that brings Claude into Slack, doesn't read all of Slack. It sees only what a workspace member sees. In practice it can read the workspace's public channels and search them by keyword, and it has no access to private channels it hasn't been invited to. Unless someone invites Claude Tag into the promotions channel, that channel stays out of its reach. Anything his team posts in a public channel is a different case, since Claude Tag can read and keyword-search those.